A Windows device with no usable OpenSSH client and no `sshClientPath` set ignores what `sshTransport` says when Claude Desktop picks a client for SSH remote sessions: all of its connections take the same route. A host's history matters too. With `sshTransport` left unset or at `auto`, a host reached by that route alone keeps using it, except where the reason was temporary. The route in both cases is Claude Desktop's built-in SSH client.